**`/rename` name limits in Claude Code**

`/rename` cleans up the session name you give it. Claude Code caps the name at 200 characters, and it replaces control characters and most invisible characters with spaces. If the name ends up empty after that replacement, Claude Code shows this message:

```
That name is empty once invisible characters are removed. Usage: /rename <name>
```